**AI Producer by OpusClip: which tools have to do with motion assets?**

Three tools in the AI Producer by OpusClip connector have "motion asset" in their names, as shown on its Claude marketplace listing:

- `list_motion_assets`
- `get_motion_asset`
- `materialize_motion_asset`

Watch the spelling, since the list tool uses the plural `assets` while the get and materialize tools use the singular `asset`. AI Producer by OpusClip is a connector for creating an editable talking-head video in chat, and its listing names motion graphics among the things a user can direct, along with cuts, captions and reframing.